**A changed fee, an unsearched answer: first check for Claude Sonnet 5.5**

A user asks a support assistant what a service charges, and Claude Sonnet 5.5 quotes the figure it learned in training without running a web search. This sometimes happens in chat and knowledge work, and it also affects questions about what is permitted or required. The stakes are highest in support and research products. Begin by rereading your prompt and deleting tool-discouraging language, meaning phrases like "only use tools when strictly necessary" or "minimize tool calls."